An organization that does not run large language models (LLMs) locally should consider where its AI services come from. Anthropic gives this advice as part of managing supply chain risk in its "Zero Trust for AI Agents" guide. Alongside the advice, the company points to its own record, saying it was among the first AI companies to earn the certification for responsible AI known as ISO 42001.